**A `pricing.models` entry for an added or mapped model**

`pricing.models` supplies model prices on a self-hosted Claude Managed Agents server, in US dollars per million tokens. An ID that you added or mapped needs an entry if it doesn't start with a known model's ID, because a session can't be given a budget when any of its models has no price. Each price goes in quotes in the settings file:

```yaml
pricing:
  models:
    acme-sonnet:
      input: "3"
      output: "15"
```